# Questions and answers: delivering a file with `Artifact` or `Projects`

Two built-in tools in the TypeScript Agent SDK can turn a local file into something a user opens. `Artifact` makes a hosted page, and `Projects` writes a doc into the claude.ai Project attached to the session.

**Which field names the local file?**
For `Artifact` it is `file_path`, a `.html` or `.md` file that every publish requires. For the `project_write` method of `Projects` it is `local_path`, which must name a file inside the working directory.

**Can the text be passed inline?**
`project_write` allows that through `content`. A call uses either `content` or `local_path`, exactly one of them.

```typescript
const note: ProjectsInput = {
  method: "project_write",
  path: "status.md",
  content: "Build is green.",
  present_to_user: true,
};
```

**What does `present_to_user: true` do?**
It flags the written doc as the deliverable that the user needs to see.

**How does each tool replace earlier work?**
`project_write` replaces the doc at `path` if there is one and creates it otherwise. `Artifact` updates an existing page in place when `url` targets it, and creates a new artifact when it doesn't.

**How does a published page get its name?**
If the HTML file has no `<title>` tag, the `title` field names the page in the browser tab and gallery.

**How can related Project material be found first?**
`project_search` sends `query` to the project's knowledge base. The `n` field caps the hits, with `5` as the default.

```typescript
const lookup: ProjectsInput = { method: "project_search", query: "build status" };
```

**Does `Artifact` work in any SDK session?**
No. It is off by default there, and publishing needs every artifact availability condition, which sessions authenticated with an API key don't meet.